An incident-investigator agent, working and shipped on Anthropic's Managed Agents platform, is the project at the center of one of Anthropic's on-demand webinars. Attendees construct it themselves, live on their own laptop, because the session runs as a hands-on workshop. That webinar is titled "How to ship and scale agents with Claude Managed Agents."